Someone who asks for a "user research plan", an "interview guide", a "usability test", "survey design" or "research questions" is using the phrases that trigger one skill in Anthropic's Design plugin. A broader need for help with understanding users through research, in any aspect, triggers it too. That skill is named `user-research`, and it covers planning a study, carrying it out and synthesizing the results. It lives at `design/skills/user-research/SKILL.md` in the anthropics/knowledge-work-plugins repository on GitHub.